# Design note: an evaluation harness for Claude built on the OpenAI SDK

**Goal.** Reuse our harness, which runs on an official OpenAI SDK, to evaluate Claude models through the OpenAI SDK compatibility layer on the Claude API.

**Endpoint.** All Claude runs go to Chat Completions (`POST /v1/chat/completions`). Test cases written for the Responses API (`POST /v1/responses`) are converted, since the layer doesn't support that API.

**Authentication.** The harness uses a Developer API key. If that key is a service account or personal key scoped to the organization, the client sets `anthropic-workspace-id` as a default header, because each request needs it.

**Retry policy for JSON cases.** A case that uses `response_format` and finishes with `finish_reason: "length"` has its output discarded, as the JSON can be cut off or absent. The harness resends once with a higher `max_tokens` or `max_completion_tokens`. A repeat of `"length"` ends the retries and flags the case, so that someone can check whether prompt and schema request identical keys and values. For models later than Claude 5.5, a schema mismatch in the response can produce this same finish reason.

**Sampling.** The harness omits `temperature` and `top_p`. Depending on the model, text generated with values other than the Claude API defaults might not carry the text watermark.

**Out of scope.** Prompt caching can't be tested here, because only the native Claude API supports it. The layer is stable and meant to avoid breaking changes, but Anthropic prioritizes the native API, which also gives the full feature set including PDF processing, citations and thinking.